**Reusing an Azure Key Vault key for Claude CMEK: two conditions**

You don't have to create a fresh key to set up customer-managed encryption keys (CMEK) for Claude on Azure. An existing key qualifies on two conditions. First, it must be a supported type: 256-bit AES (`oct-HSM`), or RSA of 3072 bits or larger (`RSA-HSM` or `RSA`). Second, it must be tagged with your organization, or it won't pass verification. Put the lowercase Anthropic organization ID into this organization tag: `anthropic-org-<ORGANIZATION_UUID>=true`.